**Rebuilding what happened in an Office add-in session**

An administrator who wants to know what a user asked Claude in Excel, PowerPoint, Word, or Outlook, and which tools ran afterward, can rebuild that sequence from telemetry. With a custom OpenTelemetry collector configured, Claude for M365 emits trace data for each turn, and the result is an ordered history of prompts and tool calls. Only tool calls that produce `agent.tool_execution` spans show up in it. The structure holding this history is the span tree, available whether the organization uses Claude Enterprise or a direct-provider deployment.